**We have two side projects: tagging support tickets by topic, and pulling totals off photos of receipts. Are structured outputs on the Claude API overkill for these?**

Not at all; both are standard cases. Structured outputs, which make Claude's responses follow a schema you define, fit when you need to:

- extract data from text or images, such as your receipt photos
- sort content into categories, such as your ticket topics
- generate structured reports or format API responses

There is also a symptom-based reason to adopt them. If careful prompting still leaves you with invalid JSON, missing fields, inconsistent types or other schema violations in Claude's answers, structured outputs are the feature meant for that problem. For the shape of the reply itself, you send your schema in `output_config.format`.